**Decision guide: when the deid component of the Deid plugin applies**

The Deid plugin for Claude hands Claude a version of a document in which placeholders stand where names and other personal information used to be, and then restores the real details in Claude's reply. The questions below follow the plugin's marketplace listing.

*Is the computer a Mac with the Deid application?* The plugin requires exactly that. The replacement of personal information and its later restoration both take place on the user's computer, not elsewhere.

*Which included component is meant?* The plugin ships with two. Capitalized Deid is the piece that runs on the user's computer. Lowercase deid is the piece for working, through the Deid application, on a document that contains personal information.

*Does the request match a case that deid's description names?* The cases it gives include these two:

1. The user asks to work on the document that is currently open in Deid. A request such as "Summarize the document I have open in Deid" fits this case.
2. The user asks to de-identify a file before working on it. De-identifying here means replacing names and other personal information with placeholders. A request such as "De-identify this file first, then tighten the wording" fits this case.

In either example, Claude works from text with placeholders, and the original information reappears in the answer once it is put back on the Mac.